After a very long session with Claude in Office on an older PC, a research assistant found that her conversation hadn't been saved. She asked what Anthropic learns about her machine when that happens.

Claude for M365 sends Anthropic coarse figures on its metrics. If the browser could not copy a conversation into storage, the metric carries the device's RAM as the browser rounds it, along with the memory limit for the add-in's scripts in 1 GB bands.

A different case is a browser that refuses to save a chat for lack of room. A metric then carries how much the add-in has stored in the browser, given in broad ranges and not as an exact figure.

No metric carries the storage byte counts. Both of these metrics go to Anthropic together with the add-in's other metrics.